Fatima took over a twelve-tab budget model from a colleague who left. The summary sheet shows #REF! in two cells, she cannot tell where the totals come from, and she must change the inflation assumption without breaking anything downstream.

Claude for Excel suits this job. It is a sidebar in Microsoft Excel for analyzing, understanding and modifying spreadsheets through conversation. Fatima can ask how specific formulas or calculation flows work across the sheets. Claude can trace errors such as #REF!, #VALUE! or circular references to their source and suggest fixes. It can also update assumptions or inputs across the model while preserving formula dependencies and relationships.

Once the model is sound, the same sidebar can build pivot tables or charts from her data, create new spreadsheets, or populate an existing template while maintaining proper formula structure.